A request does not have to name a specific model to match the triggers for deep learning single-cell guidance in Anthropic's Bio-Research plugin. Mentions of batch correction, data integration, reference mapping, latent space, multi-modal, CITE-seq, multiome, variational autoencoder or VAE all count. So do the names scArches, sysVI, veloVI, DestVI, MultiVI, PeakVI, totalVI, scANVI and scVI. These terms are listed as triggers in the description of the plugin's scvi-tools skill.